**Q: Claude login: custom protocol or something standard?**

Standard. Sign in with Claude, which is in beta, runs on Claude Platform OAuth. Every sign-in is an OpenID Connect (OIDC) authorization code flow, and it uses Proof Key for Code Exchange (PKCE). Anthropic acts as the OpenID provider.

In practice, your app sends the user to Claude, gets a code back, and exchanges that code for a signed ID token describing the user. If you have integrated OIDC with PKCE before, the shape will be familiar, though endpoints, parameters and behavior can change during the beta.